**Q: I want Shift+Enter to add a new line in my Claude Code prompt. I'm on Apple Terminal and figured the setup command handles any terminal. Wrong?**

It doesn't cover every terminal. Claude Code's `/terminal-setup` command enables Shift+Enter for newlines in IDE terminals, Warp, or Alacritty, and Apple Terminal is not supported by `/terminal-setup`. To use the command, open Claude Code in one of the supported terminals and run:

```
/terminal-setup
```

If you are reconsidering your terminal anyway, the Claude Code team recommends Ghostty, for two reasons: synchronized rendering and 24-bit color. That recommendation is about display, separate from the Shift+Enter setup.